GREEN (Acceptable) is one tier of the three-tier system that Step 5 of the `/review-contract` skill in Anthropic's legal plugin uses to classify deviations from an organization's negotiation playbook. It covers clauses that align with or are better than the standard position, and minor commercially reasonable variations that do not materially increase risk. The action is to note for awareness, with no negotiation needed. Examples include a liability cap of 18 months of fees against a 12-month standard (better for the customer), a 2-year mutual NDA term against a 3-year standard, and governing law in a well-established commercial jurisdiction close to the preferred one.